A chief of staff to a CFO has to sign off on a refreshed management presentation. A statement like "revenue will be updated" is too vague for her; she wants to know precisely which words on which slides will change.

Phase 2 of the deck-refresh skill produces that detail. The skill, part of the pitch-agent plugin in Anthropic's anthropics/financial-services repository, tells Claude to read every slide and build a list. For each old value, the list records three things: every location where it appears, the exact text it appears as, and what it will become. That list is the plan shown to the user. One entry from the skill's example reads:

```
$485M → $512M (Revenue)
  Slide 3  — Title box: "Revenue grew to $485M"
  Slide 8  — Chart axis label: "485"
  Slide 15 — Footnote: "$485.0 million in FY24 revenue"
```

Because the exact text is recorded, differently written instances show up side by side.